Ben is a furniture maker who models his pieces in Blender and has never written a line of code. He knows that scripts could spare him from editing a hundred objects one at a time, but he assumes automation is only for programmers.

Knowing Python is not required for the Blender connector, which links Claude Desktop to the scene open in Blender on the same machine. Ben describes the result he wants in ordinary language, and Claude writes and runs the Python through Blender's Python API. If he would like to check what is about to happen, or pick up some scripting along the way, he can ask to see the code first. The changes apply to his open session and are written to disk when he saves in Blender.